A Safety Case response file, written by your team in Enterprise Frontier Safeguards (beta) to report its findings, produces no message from Anthropic when it's invalid. Check the file yourself against the validity rules, which cover its path, fields, categories, size, and encryption. Anthropic counts the first valid response that it reads, and you can't change the response after that point. Until Anthropic has read a valid one, you can replace the file.